`certificate signed by unknown authority` names the error whose fix you apply when the TLS check of `doctor` fails and a forward proxy intercepts TLS. `doctor` is the diagnostic command of the tunnel client in a Claude Enterprise MCP tunnel install. If no forward proxy intercepts TLS, a TLS failure sends you to the firewall. Failures on DNS or TCP have their own step: compare your firewall rules with the outbound connections of the tunnel stack. With a research preview tunnel, these fixes apply on release 3.0.0 or later.